**How do I stream Claude's output in TypeScript and still have my tools run automatically?**

Use the beta tool runner in `@anthropic-ai/sdk` and pass `stream: true`. The tool runner is the SDK helper that calls Claude, executes the tools that Claude requests, and continues the conversation for you. You create it with `client.beta.messages.toolRunner`:

```typescript
import Anthropic from "@anthropic-ai/sdk";

const client = new Anthropic();

let runner = client.beta.messages.toolRunner({
  model: "claude-opus-5-6",
  max_tokens: 64000,
  tools: [getWeather],
  messages: [
    { role: "user", content: "What's the weather in Paris and London?" },
  ],
  stream: true,
});
```

Here `getWeather` stands for a tool you defined earlier with the SDK's `betaZodTool` helper. Iterating `runner` with `for await` then gives you one message stream per turn.